**F1 score in the Claude Cookbook RAG guide**

The F1 score is the harmonic mean of precision (the share of retrieved chunks that are relevant) and recall (the share of correct chunks that were retrieved). The Claude Cookbook's retrieval augmented generation (RAG) guide defines it as 2 × (Precision × Recall) / (Precision + Recall). It runs from 0, the worst performance, to 1, perfect precision and recall, and it tends toward the lower of its two inputs. The guide's Python code derives it from the averages over all questions:

```python
f1 = (
    2 * (avg_precision * avg_recall) / (avg_precision + avg_recall)
    if (avg_precision + avg_recall) > 0
    else 0
)
```